The account-research skill of the Common Room plugin, in Anthropic's knowledge-work-plugins repository, treats web search as conditional. Claude is told to skip it when Common Room returns rich data. A search is called for in two cases: the data is sparse, meaning few properties, no activity and no scores, or the user asks for news or external context. The query is `"[company name]" news`, limited to the last 30 days, and Claude looks for funding, acquisitions, launches and executive changes.